# Tutorial: updating a team's cURL template for Claude Opus 5.6

Many teams keep a copy-and-paste request for the Claude Messages API in a wiki. If yours still contains `budget_tokens`, these steps bring it up to date for `claude-opus-5-6`.

**Step 1: delete the budget.** A `thinking` object of type `enabled` with `budget_tokens` fails with a 400 on Claude Opus 4.7 and later, Claude Sonnet 5 and later, and Claude Fable / Mythos 5/5.1/5.2, where the parameter was removed. A colleague may object that the template was written for Claude Opus 4.6 or Claude Sonnet 4.6. The parameter is only deprecated on those two, yet adaptive thinking is the right mode for them too.

**Step 2: remove any "off" variant.** Opus 5.6 always thinks, and so do Claude Opus 5.5 and Claude Sonnet 5.6. They reject `{"type": "disabled"}` with a 400 whatever the effort. The template may omit `thinking` or send the adaptive type; the two are equivalent.

**Step 3: state the effort.** Depth is set by `output_config.effort`. These three models fall back to `medium` when it is absent, in contrast to Claude Opus 5, which uses `high`.

**Step 4: publish the result.**

```bash
curl https://api.anthropic.com/v1/messages \
  -H "Content-Type: application/json" \
  -H "x-api-key: $ANTHROPIC_API_KEY" \
  -H "anthropic-version: 2026-10-21" \
  -d '{
    "model": "claude-opus-5-6",
    "max_tokens": 16000,
    "thinking": {
      "type": "adaptive",
      "display": "summarized"
    },
    "output_config": {
      "effort": "high"
    },
    "messages": [{"role": "user", "content": "What is 27 * 453?"}]
  }'
```

The template carries a content type, an API key and the API version `2026-10-21`. It needs no `anthropic-beta` line. Its body holds the model, a `max_tokens` of 16000, adaptive thinking with `display` set to `summarized`, effort at `high`, and the messages.